# The Text Editor Tool: a built-in schema with developer-supplied code

Tool use lets Claude ask an application to perform an action and then read the result. A custom tool has two halves, and the developer writes both of them. The first half is a JSON schema, which tells Claude that the tool exists and how to call it. The second half is a function that does the actual work. A tool such as `get_current_datetime` or `set_reminder` pairs one schema with one function in this way.

The Text Editor Tool divides the labor differently. It is a built-in Claude tool for file system access and text editing, and Claude already holds its JSON schema and knows how to phrase requests for it. The schema is the only part that is built in. The code that opens, edits and creates files still comes from the developer, who writes functions to handle each request that Claude sends.

Once those functions exist, Claude can work with files and directories the way a software engineer does. Five abilities are available:

- viewing the contents of a file or a directory
- viewing a specific range of lines in a file
- replacing text in a file
- creating a new file
- inserting text at a given line number

Combined, these operations make Claude a code assistant. It can read existing code and analyze it, add new files and functions, modify code that is already there, set up test files, and refactor across several files.

The Text Editor Tool is therefore a foundation for AI-powered development tools that resemble modern code editors with integrated AI features. A user of such a tool asks for a code change, and the change is made directly in the file system.